The issue tracker at a mobile game studio is filling with duplicates, because Claude files a new bug whenever someone in Slack reports a crash. The developer wants to tell Claude, from a script, to search first.

The tracker access comes from a Claude Tag Bundle, a named set of access with optional instructions for Claude. The Claude Tag API, in beta for Claude Enterprise organizations only, replaces those instructions with an update call. In the Python SDK:

```python
client = anthropic.Anthropic()

bundle = client.beta.organization.claude_tag.bundles.update(
    "capp_011CZkZjLP1cWxj5EtMmdgbq",
    instructions="Look for an open issue before you file one.",
)

print(bundle.instructions)
```

The first argument is the Bundle's `capp_` ID. The new text replaces the old text and must follow the rules for Bundle instructions. The call returns the Bundle, so `bundle.instructions` shows what is now set. The Enterprise Admin API key needs the `write:claude_tag` scope.